Explaining a topic to a person who knows nothing about it is the purpose of one community plugin for which pictures matter more than text. Its output is an HTML artifact in which the pictures are big and the words are very few. The plugin is named eli5, and it offers to explain any topic "like I'm 5". It sits in anthropics/claude-plugins-community, a GitHub repository of community-contributed plugins for Claude Cowork and Claude Code. That repository carries a deprecation warning, which says it will be archived and then deleted and directs users to claude.ai/plugins.